**The Dropbox connector for Claude**

The Dropbox connector for Claude is an integration listed in the Claude marketplace under the description "Search, organize, and take action on your Dropbox content." It links a person's Dropbox files directly to Claude. Once it is added, the user can search their Dropbox, organize files, save content that Claude has generated, and create sharing links, all without switching to another tool.

Access is bounded by Dropbox itself. The connector respects the permissions the user already has in Dropbox, and Claude works only with files that the user can already access.

The connector exposes its abilities as tools, which are named operations Claude can call. There are 19 of them. They are grouped below by what their names refer to:

- Finding and reading: `search`, `list_folder`, `fetch`, `file_preview`, `get_file_metadata`, `download_link`
- Creating and organizing: `create_file`, `create_folder`, `copy`, `move`, `delete`
- Shared links: `create_shared_link`, `get_shared_link_metadata`, `list_shared_links`
- File requests: `create_file_request`, `get_file_request`, `list_file_requests`
- Other: `check_job_status`, `who_am_i`

Shared links and file requests each get three tools, one whose name begins with `create`, one with `get` and one with `list`. Together these two groups account for six of the 19 tools.